# Code review: testing instructions in an MCP server's README

A pull request adds this block to the README of a Model Context Protocol (MCP) server built with the Python MCP SDK. It is meant to explain how to open the MCP Inspector, the SDK's browser-based tester.

```text
## Testing
1. Run: mcp dev mcp_server.py
2. Open port 6277 in a browser
3. Click "Connect", then "List Tools"
```

**Comment on line 1.** The command is right for a server in `mcp_server.py`, but a step is missing before it. The project's Python environment has to be activated first, and the README is the place where contributors will look for that exact command. Please also state that Node.js 22.19 or later is needed, since `mcp dev` now starts version 2 of the Inspector.

**Comment on line 2.** Avoid hard-coding the port. `mcp dev` starts a development server and prints a local URL to open. Two ports can appear in that output: a sample version 1 run listed a proxy server on port 6277 and the Inspector at `http://127.0.0.1:6274`. Tell readers to use the Inspector address shown in their terminal.

**Comment on line 3.** Both buttons belong to version 1. Version 2 replaces "Connect" with a switch on the server's card, and its Tools tab shows the server's tools with no "List Tools" click.

**Suggested revision:**

```text
## Testing (requires Node.js 22.19 or later)
1. Activate the project's Python environment
2. Run: mcp dev mcp_server.py
3. Open the Inspector URL printed in the terminal
4. Turn on the switch on the server's card
5. Open the Tools tab and select a tool
```